Each `filter[]` dimension on the Claude API's Get Chat Project Usage endpoint (Claude Enterprise, `read:analytics` scope) expects its own value form. `project_id` takes a tagged project id (`claude_proj_...`), and `user_id` takes a tagged user id (`user_...`). `rbac_group_id` takes either the tagged id (`rbac_group_...`, as emitted in responses and by the spend-limits API) or a bare group UUID. A group filter matches users who held the group at any point during each covered UTC day, which is called time-of-usage attribution.

```
filter[]=project_id:claude_proj_...
filter[]=user_id:user_...
filter[]=rbac_group_id:rbac_group_...
```